**Reviewing a colleague's agent config: what should be in it?**

*First time checking one of these for Claude Managed Agents. What's the checklist, and is it a one-shot object?*

Look for four things: the tools the agent can use, its skills, the model, and the system prompt. Those four make up the agent config. Sandbox details are not on that list, since they go in a different object called the environment config.

As for lifespan, the agent config is not tied to one run. A run is called a session, and the config can be reused for many of them. It is also versioned, so treat the thing you are reviewing as a version of a lasting definition.